**Q: Plain text has no pages. So what location does Claude give me when it cites a text document?**

Character positions. When you enable Claude's citations feature on a plain text document, meaning a document block whose `source` has type `text` and media type `text/plain` and which includes `"citations": { "enabled": True }`, you receive `CitationCharLocation` objects in place of page locations. Each one gives character positions within the text you supplied. With those positions, your application can highlight the exact sentences or paragraphs Claude referenced. PDFs behave differently: their citations locate the passage with `start_page_number` and `end_page_number`, so code that handles both formats has to read both kinds of location.